A trade journalist is writing about how engineers react when an AI coding tool arrives at work. She has statistics, but she wants the words of a working engineer, with a name and job title she can print accurately.

One such statement appears in Anthropic's article "Fix software bugs faster with Claude," dated October 28, 2025, in the part about Ramp, a company that uses Claude Code across hundreds of services. Claude Code is Anthropic's command line tool for agentic coding. Austin Ray, Senior Software Engineer, said: "When we discovered Claude Code, our teams immediately recognized its potential and integrated it into our workflows."

She can quote the sentence exactly, credit it to Austin Ray with the title Senior Software Engineer, and note that it was published by Anthropic alongside Ramp's reported results.